Comparing dates is how you choose which workspaces to save before finishing a database restore of self-hosted Claude Managed Agents. Sessions that came into existence after the backup are the ones whose `/workspace` files can be lost, so you need to know when each was created. With Docker Compose, ask Docker about the session's volume:

```bash
docker volume inspect <name>
```

With Kubernetes, read `.metadata.creationTimestamp` from each `sandboxclaims` object in the environment's namespace. Google Kubernetes Engine is the exception, because there the resource to query is `sandboxes`.